**Origin changes and the Claude Office add-in's storage bucket**

The origin of the Claude Office add-in, its `scheme://host:port`, determines which browser storage bucket it reads. Serving the add-in from a new host, switching `https` to `http`, or using a different port creates a new origin and therefore a new, empty bucket. The old bucket still exists, but nothing reads it. Rebuilding the machine or wiping the browser profile is more severe: the data is gone, and Anthropic cannot restore it. These effects are documented in Anthropic's `claude-for-msft-365-install` plugin.